An extension attribute on Anthropic's Entra app holds at most 256 characters, which a policy list soon exceeds once it contains more than a single statement. Size is the secondary obstacle, though. The app carries only eight keys as extension attrs, and the Claude Office add-in's access-control key is absent from that set. For admins using the claude-for-msft-365-install plugin, this leaves two places for the allow/deny statements known as `access_policies`: the add-in manifest or bootstrap.